**I figure I'll bind our external storage to a user profile now and switch it to another one later if plans change. Any problem with that?**

Yes: the binding is permanent. In the Claude API's beta Create External Storage call (header `anthropic-beta: efs-2026-10-01`), the optional `user_profile_id` binds the registered bucket to a user profile, and it can't be changed later.

```json
{
  "provider_config": {
    "type": "aws",
    "account_id": "111122223333",
    "bucket_name": "acme-safety-retention",
    "region": "us-east-1"
  },
  "user_profile_id": "uprof_01SDCCSbTxrXDpWc1phhtcfK"
}
```

Setting it has two further consequences. The storage can be attached only to Workspaces that have this profile, and the bucket's setup must name the same ID. The returned object shows the binding in its own `user_profile_id` field, which is null for storage bound to no profile.